**Q: Our company sends some Claude API requests on behalf of another party rather than for ourselves. Is there a way to mark whose request it is, or does that have to go into the prompt text?**

There is a header for this. On the Claude Messages API endpoint `POST /v1/messages`, set `anthropic-user-profile-id` to the user profile ID that the request should be attributed to. It is intended for the situation you describe: acting on behalf of a party other than your own organization. The value is a string and the header is optional, so a request to `/v1/messages` doesn't have to carry it. Because the attribution travels as a header, it stays separate from the `messages` content in the request body.